An account manager at a catering-menu translation startup is leaving on Friday, and IT's offboarding list says to strip her name from every tool. One of those is the tester roster for the company's live app, which has an update awaiting Anthropic's approval.

That roster is the **Test users** list of a Linked billing app, the beta feature through which customers link organizations and pay for requests. Removing someone from it ends every connection to the app that this person approved. While a live app's change is in review, those connections can include one to a customer's organization. New requests that bill the affected organizations typically stop within about 10 seconds. Before anyone clicks **Remove** in the Claude Console, the team should ask which organizations she connected and warn any restaurant group whose link would end.